**Getting `AADSTS9010010` from Entra ID when signing in to a managed MCP server in Claude Desktop on 3P. Why?**

Entra ID is rejecting the OAuth `resource` parameter. By default, when Claude Desktop on 3P signs in to a remote server from `managedMcpServers`, it sends the URL that the server publishes as `resource`. That parameter ties the token to this particular server. Entra ID returns `AADSTS9010010` when the URL is not an Application ID URI in your tenant.

For identity providers that reject the parameter, the boolean `oauth.omitResource` stops the app from sending it. It requires a client ID, a scope and one sign-in server. It carries a risk: `scope` alone then decides which API the token is for, so check that it names this server's app.